A conversation's opening request has nothing before it, yet it still has to opt in to cache diagnostics, the Claude API feature for explaining prompt cache misses, so that the next turn has something to compare with. It does so by sending a null value:

```json
"diagnostics": {"previous_message_id": null}
```

Python code writes `None` for that null. From the second turn onward, the prior response's `id` takes its place. Both cases use the same field, `diagnostics.previous_message_id`.